The `/write-query` skill of Anthropic's Data Analyst plugin, which turns a plain-language description into SQL, gives Claude a workflow of six steps. Claude is to understand the request, determine the SQL dialect, discover the schema, write the query, present the query, and offer to execute it. Schema discovery, the third step, applies only if a data warehouse is connected.